**A line item that can't be bought off the shelf**

The project plan for a chess-coaching site includes two weeks to "train Claude on our annotated games, so that it learns to act as an assistant." The engineer assigned to the job finds no way to start it.

What the plan describes is fine-tuning: further training a pretrained language model on additional data. The Claude API does not currently offer fine-tuning. A team that is interested in exploring the option should ask its Anthropic contact.

Part of the plan's premise also needs correcting. Claude is not a bare language model. It has already been fine-tuned to be a helpful assistant, so that part of the planned work has been done. The engineer can take the self-serve training step out of the schedule and raise any remaining interest with Anthropic.